Lucía keeps a hand-edited spreadsheet recording which sign-up method each authorization server accepts, and her Model Context Protocol (MCP) client for a property-management tool reads from it. The list goes stale whenever a server changes.

Under MCP authorization (version 2026-07-28), the authorization server reports this itself in its OAuth Authorization Server Metadata. Two fields matter:

- `client_id_metadata_document_supported` indicates support for Client ID Metadata Documents, where the client ID is an HTTPS URL pointing to a JSON description of the client.
- `registration_endpoint` indicates support for Dynamic Client Registration, which is deprecated as of 2026-07-28 and serves as a fallback.

A server advertises the first like this:

```json
{
  "client_id_metadata_document_supported": true
}
```

Lucía drops the spreadsheet. Unless her client holds pre-registered credentials for a server, it checks the first field, then looks for the second.